To check which Claude Code plugins are installed, at what version and scope, and in what status, run the listing subcommand from your shell or a script. For JSON output, pass `--json`. If `--available` or `--data-size` seems to change nothing, check whether `--json` is missing, since both flags do nothing unless it is also passed. The subcommand is `claude plugin list`.

```bash
claude plugin list --json --available
claude plugin list --json --data-size
```